A platform lead at a logistics firm watches her engineers spend whole sprints bumping library versions and filling gaps in tests while new features wait. She wants to know whether any large company has handed that upkeep to an AI system.

Mercado Libre did. Anthropic's customer case study describes it as the leading e-commerce and financial technology company in Latin America, with operations in 18 countries. Mercado Libre rolled out Claude Code across its engineering organization. The goal was to help the team ship faster by shifting infrastructure upkeep onto Claude. That upkeep covered three kinds of work: version migrations, dependency patches and test coverage, spread across 40,000 microservices, the many small services that make up its systems. According to the case study, the rollout made Mercado Libre's developers more productive.